Multi-step work that crosses Shopify, WooCommerce, Google Merchant Center, Google Search Console, Google Analytics 4, Google Ads, Microsoft Ads (Bing Ads) and Meta Ads has its own component in the Claude marketplace plugin Windsor.ai for Shopping Feeds. The plugin's listing describes that component as a "Shopping feeds analyst for Windsor.ai", and its name is `shopping-analyst`.